`risk_detection.serve` hides risk detection from a self-hosted Claude Managed Agents console when it is `false`. The fix is to take the setting out of the settings file and apply the change. Docker Compose deployments have a second place to inspect: if `.env` sets `CMA_RISK_DETECTION__SERVE`, delete that line and follow the Docker Compose restart step. A server release that doesn't include risk detection produces the same symptom, and that case calls for upgrading the server.